**Questions about adding a Stop button to a Claude Managed Agents app**

*Which call halts a session that is working?*
The interrupt is an ordinary client event named `user.interrupt`, sent the same way as other events. With the TypeScript SDK, where Managed Agents sessions sit under `client.beta`:

```ts
await client.beta.sessions.events.send(session.id, {
  events: [{ type: 'user.interrupt' }],
})
```

*Can the interface show "Stopped" once that call returns?*
No. The session continues to run until it arrives at a safe boundary, and only then goes idle. A "Stopping" label is accurate during that interval.

*How does the client learn that the session is done?*
It keeps reading the session's event stream and leaves the loop on one of two signals:

```ts
for await (const event of stream) {
  if (event.type === 'session.status_terminated') break
  if (
    event.type === 'session.status_idle' &&
    event.stop_reason.type !== 'requires_action'
  ) break
}
```

*Why is `requires_action` excluded from the exit condition?*
That stop reason means the agent is waiting on the client. One cause is a tool call that needs approval. Its `agent.tool_use`, `agent.mcp_tool_use` or `agent.custom_tool_use` event carries `evaluated_permission === 'ask'`, and the session idles until a `user.tool_confirmation` arrives. Async tools differ: just the one call waits for the decision, and the session might never emit that idle event.

*Is there a known sequence to imitate?*
The reference example `interrupt.ts` has three steps. It fires the interrupt as soon as a `span.model_request_start` event appears on the stream, it drains events until the session is idle, and it then checks the outcome through `sessions.retrieve()`.